**`cli_op_permissions_enabled` update (Compliance API)**

`cli_op_permissions_enabled` is the `type` of the `CliOpPermissionsEnabled` object, which can appear in the `updates` array of a `claude_user_settings_updated` activity returned by the Claude Compliance API (`GET /v1/compliance/activities`). It records that the CLI operation permissions setting was changed. Despite the `_enabled` suffix, the values are not booleans: `previous_value` and `current_value` are optional maps of strings, or null. The first holds the setting immediately before the change and the second holds it immediately after.